**The `/draft` command in Claude for Law School Clinics**

`/draft` is the command in the legal-clinic plugin of Anthropic's anthropics/claude-for-legal repository that generates first drafts for all clinic documents. Its scope includes form population, with asylum applications, eviction answers and protective order petitions among the examples. It works from practice-area templates and applies jurisdiction-aware formatting. The full workflow is documented in `skills/draft/SKILL.md`. Like every output of the plugin, what `/draft` produces is a draft for student analysis and review by a supervising attorney.